Omar is planning a Friday change to `gateway.yaml` on his company's Claude apps gateway: rename each policy's `cli` key to `code`, then push configuration to laptops the following week. The policies already carry a `desktop` key for Claude Desktop users.

The order should be reversed. A policy's `code` settings apply in Claude Desktop's Code tab only when the Claude Code managed settings on the machine running the session name the gateway. Omar should deploy those client-side managed settings first, including to the remote hosts used over SSH, and rename the key afterwards.

Renaming early has consequences on Claude Desktop 2.9939.2 or later. Over HTTPS with bundled Claude Code v2.1.296 or later, the Code tab doesn't start. With an earlier bundled version, or over plain HTTP, it starts without the `code` settings.